**`ANTHROPIC_AUTH_TOKEN` and `ANTHROPIC_BASE_URL` in a corporate launcher**

`ANTHROPIC_AUTH_TOKEN` is one example of the credential that a corporate launcher sets in Claude Code's environment, used for a gateway. With another provider, the launcher sets the variable that the provider's credential uses. `ANTHROPIC_BASE_URL` arrives from Claude Desktop on 3P, and the launcher either passes it on or replaces it with the gateway's address. The launcher has to supply the credential because Claude Desktop passes no inference credential and no `inferenceCustomHeaders` when a launcher starts Claude Code, although Code sessions keep the provider and endpoint from Claude Desktop's configuration.